Cutting the cache read price to a quarter while holding the per-token price steady was the pricing change after Claude Fable 5. Input and output stayed at $10 and $50 per million tokens, reads from the cache dropped to $0.25 (0.025x), and batch costs $5/$25. The model with these rates is still served and selectable by ID, although `claude-fable-5-2` is preferred for new projects. It is the previous Fable, Claude Fable 5.1 (`claude-fable-5-1`).